The Claude Tag custom connector for the Atlassian gateway, used for API tokens with scopes, takes the **Basic** credential type. Its **Username** is the dedicated Atlassian account's email, its **Password** is the API token, and **Allowed websites** contains `api.atlassian.com`. Two entries go under **Path prefixes**:

```text
/ex/jira/<cloud-id>/
/ex/confluence/<cloud-id>/
```

Both use the same cloud ID, the identifier of the Atlassian site, written in lowercase. After entering a **Name** as well, click **Connect** to save.